Video at 720p is on by default from version 2.8.0 of the Zoom Meeting SDK for Web in the full-page Client View, while 1080p, which is for webinars, stays off unless requested. Both resolutions depend on SharedArrayBuffer. The switches are passed to `ZoomMtg.init()`: 720p is controlled by `enableHD` and 1080p by `enableFullHD`. A developer working in a dev environment that lacks COOP/COEP headers uses the cross-origin flag `disableCORP`.

```javascript
ZoomMtg.init({
  leaveUrl: 'https://yoursite.com/meeting-ended',
  disableCORP: !window.crossOriginIsolated, // Auto-detect SharedArrayBuffer
});
```